**Code review: a Python settings module for Claude Mythos 5.1**

The pull request adds this module to a service run by an organization with verified access to Claude Mythos 5.1:

```python
MYTHOS_MODEL_IDS = {
    "claude_api": "claude-mythos-5-1",
    "bedrock": "claude-mythos-5-1",
}
# TODO: link the Mythos-only system card
# TODO: when is this model retired?
```

**Comment 1, on the `bedrock` entry.** This value is wrong. On Amazon Bedrock the ID is `anthropic.claude-mythos-5-1`, and on Amazon Bedrock (bedrock-runtime) it is `global.anthropic.claude-mythos-5-1`. The plain `claude-mythos-5-1` is right for the Claude API, Microsoft Foundry and both Claude Models on Google Cloud offerings (Google managed and Anthropic managed). For background, Claude Platform's "Model IDs and versioning" page explains model IDs, aliases and pinned snapshots: https://platform.claude.com/docs/en/about-claude/models/model-ids-and-versions.

**Comment 2, on the first TODO.** The system card, Anthropic's report of safety evaluations and deployment decisions, is a joint one. One card covers Claude Fable 5.1 together with Claude Mythos 5.1, so link that.

**Comment 3, on the second TODO.** Claude Mythos 5.1 has the status Active (verification required), with retirement not sooner than September 1, 2027. That date is the earliest possible retirement, so word the comment that way. Point readers to the "Model deprecations" page, where Anthropic lists the lifecycle status and retirement commitment of every Claude model.

Suggested revision:

```python
MYTHOS_MODEL_IDS = {
    "claude_api": "claude-mythos-5-1",
    "bedrock": "anthropic.claude-mythos-5-1",
    "bedrock_runtime": "global.anthropic.claude-mythos-5-1",
}
# System card (shared with Claude Fable 5.1):
# https://www.anthropic.com/claude-fable-5-1-mythos-5-1-system-card
# Retirement not sooner than September 1, 2027. Lifecycle status:
# https://platform.claude.com/docs/en/about-claude/model-deprecations
```